The Generative AI pricing page from Google Cloud lists the prices for Claude Models on Google Cloud (Google managed), and Google Cloud is also the company that invoices you. Endpoint type influences the price too. The offering has global, multi-region, and regional endpoints, and on Claude 4.5 and later models the multi-region and regional ones cost 10 percent more than global endpoints.